**`WebFetchURLSourceToolReference` in the Claude Messages API**

`WebFetchURLSourceToolReference` is the Claude Messages API object that forms one entry of a web fetch tool filter's `tools` list. A tool filter helps decide which tools' results contribute to the URLs that web fetch may fetch. The object has two fields:

```
type: "tool_reference"
name: string
```

The `name` must name a tool declared in the same request's `tools[]`.